The rust-analyzer-lsp plugin for Claude Code, a Rust language server kept in Anthropic's anthropics/claude-plugins-official repository, includes a macOS option among the installation methods in its README. That option uses Homebrew to install rust-analyzer:

```bash
brew install rust-analyzer
```

The README's recommended method is rustup, and Homebrew is offered as another way for macOS users.